A shift supervisor is waiting for last night's output figure. The merged plant workbook shows one count and the raw export shows another, and the person preparing the report is tempted to print whichever looks more plausible.

The consolidated dataset contract in the claude-for-manufacturing plugin rules that out. Where the joined dataset from `data-consolidate` and a raw export disagree on a count, a skill says so rather than choosing. It reports both numbers, names which came from which, and lets the plant say which system is right. The contract treats the gap as a finding about the export, not as a number to pick between. Citing the plugin's `absent-is-not-zero.md`, it calls quietly resolving the gap the failure mode, because "a supervisor reading one number never learns there were two."